Someone without a lawyer who must get a corporate filing reviewed can ask a professional regulator for a referral. In England & Wales that means the SRA or the Bar Standards Board; in Scotland, Northern Ireland, Ireland, Canada or Australia, the Law Society; in the US, the state bar; and in other places, the local equivalent. This advice appears in the filing gate for non-lawyers in the entity-compliance skill, part of the corporate-legal plugin in `anthropics/claude-for-legal`.